Whether Python structured outputs code from Claude Opus 4.5 or 4.1 survives the move to Claude Opus 5.6 depends on the kind of object it passes. Given a schema dictionary, Python SDK v1.0 and later raises a `TypeError`. Given a Pydantic model through `stream()` or `parse()`, the SDK forwards it as `output_config`, so the call runs unmodified and without a beta header. The deprecated parameter in both cases is `output_format`.